**Porting a batch downloader to the Anthropic C# SDK**

*I've shipped plenty of SDK integrations, so I guessed that create, retrieve and results would all be one-word methods under `client.Messages.Batches`. The first two worked. What's the third called for Claude message batches?*

It's `ResultsStreaming`. The Anthropic C# SDK has no `client.Messages.Batches.Results(...)`, and reaching for that name is a common mistake with the Message Batches API. Pass the batch's `ID`:

```csharp
await foreach (var item in client.Messages.Batches.ResultsStreaming(batch.ID))
{
    Console.WriteLine(item.CustomID);
}
```

While you're porting, watch for any logic that depends on position. The items can arrive in any order, so the first item you receive isn't necessarily the answer to the first request you submitted.